# Worked example: one Claude Code agent file, run two ways

This agent file sits in a project's `.claude/agents/` directory and lists two MCP servers:

```yaml
---
name: browser-tester
description: Tests features in a real browser using Playwright
mcpServers:
  - playwright:
      type: stdio
      command: npx
      args: ["-y", "@playwright/mcp@latest"]
  - github
---
```

`playwright` is an inline definition, written out in the file and scoped to this subagent only. `github` is a string reference that reuses a server already configured in the session. Claude Code honors the `mcpServers` field in both contexts where an agent file can run.

**Run 1: as a subagent.** You @-mention `browser-tester`, or Claude spawns it through the Agent tool. The inline `playwright` server connects as the subagent starts and stays connected until the last agent using it finishes. For `github`, the subagent shares the connection that the parent session holds.

**Run 2: as the main session.** You launch Claude Code with `--agent` or set the `agent` setting. Now `playwright` connects at startup, next to the servers from `.mcp.json` and your settings files. If the file defined a remote server over HTTP or SSE that you had used before, `/mcp` could show it with the `cached` status instead.

**What both runs require.** Because the file belongs to the project, Claude Code loads `playwright` only once you have trusted the folder it came from. Trust on a parent folder isn't accepted, and neither is the automatic trust that a `-p` or SDK session gets for hooks in settings files. Releases before v2.1.238 loaded the server without this check.